**Q: Claude called `wait`, but my table of background jobs is empty. Should I sleep for the timeout anyway?**

Answer straight away. With async tools on the Claude Messages API, you hold a `wait` call (leave it unanswered for a while) so that a running tool call has time to produce a result. When no call is running, nothing can arrive during the hold. The situation is valid: with `wait_20261101` in `tools`, Claude can call `wait` in any response.

If your message carries no late result and leaves no call running, Anthropic recommends this `content`, which the API doesn't check:

```json
{ "type": "tool_result", "tool_use_id": "toolu_02", "content": "No call is running." }
```